**Educational styles built into Claude Code**

Two styles with an educational purpose came built in with version 1.0.81 of Claude Code, Anthropic's agentic coding tool for the terminal. One is called "Explanatory" and the other "Learning". They shipped as part of the release of a broader feature named output styles, which first appeared in that same version, 1.0.81.